Anthropic's guide "Zero Trust for AI Agents" attaches caveats to its three ascending capability tiers, Foundation, Enterprise and Advanced. The countermeasures it outlines depend on supporting infrastructure and services surrounding an organization's agentic deployments. Every capability it describes exists today, the guide says, but tooling and adoption are still maturing. It tells readers to expect the Advanced tier to become Enterprise standard as the space evolves, and Enterprise to become Foundation.